"Do we email someone or fill out a form?" asks the developer of a bakery chain's staff-rota assistant. The chain reaches Claude through a cloud provider, also has an Anthropic account team, and wants Claude Opus 5.6 under legacy zero data retention (Legacy ZDR).

There are four cases, and an organization follows the first one that describes it:

1. It runs a platform that offers Claude to its own customers.
2. It uses Claude through a cloud provider.
3. It has an Anthropic account team.
4. It has no account team.

Cases one to three begin by asking the account team about eligibility. Case four applies in the Verification Portal, unless the organization already qualifies for Enterprise Frontier Safeguards.

The bakery matches both the second and third cases, so the second governs. It asks its account team, and uses 30-day retention unless Anthropic has confirmed eligibility.